**We offer Claude to our own customers. What actually changes in the EFS roles if a customer deploys the stack without a `UserProfileId`?**

The external ID that the roles demand changes. To assume a role in an Enterprise Frontier Safeguards (EFS) customer-held bucket stack, Anthropic must pass a matching `sts:ExternalId`, which the CloudFormation template builds in one of two forms:

- With a UserProfileId: `anthropic-efs:${OrganizationId}:${UserProfileId}`
- Without one: `anthropic-efs:${OrganizationId}`

`OrganizationId` is the Anthropic organization id, not the AWS Organizations id. With the longer form, the roles accept only the calls Anthropic makes for that one customer. With the shorter form, they accept calls made for the whole organization, which can include your other customers. A bucket meant for one customer shouldn't be deployed without that customer's `uprof_` ID.